# `meeting:read:list_polls` and `meeting:write:batch_polls`

`meeting:read:list_polls` is the granular OAuth scope for the Zoom endpoint "List meeting polls", and `meeting:write:batch_polls` is the one for "Perform batch poll creation". These pairings come from the Polls table in `granular-scopes.md`, a reference shipped with the partner-built Zoom plugin for Claude in anthropics/knowledge-work-plugins. Both scopes are also listed with `:admin` and `:master` suffixes.

```
meeting:read:list_polls
meeting:read:list_polls:admin
meeting:read:list_polls:master
meeting:write:batch_polls
meeting:write:batch_polls:admin
meeting:write:batch_polls:master
```